**New admin here. Is there anything to switch on in Google Cloud before Claude Desktop can open email attachments?**

Yes: enable the Gmail API in your organization's Google Cloud project. Google's guide to its Workspace MCP servers, at `https://developers.google.com/workspace/guides/configure-mcp-servers`, describes how. The feature is for Claude Desktop 19.56994.0 or later on third-party inference, with Google's Gmail MCP server listed in `managedMcpServers`, and it handles attachments of up to 12 MB each. While you are in the Google Cloud console, confirm that **Use this client for an AI-powered agent** is selected on your OAuth client under **Google Auth Platform > Clients**. Without it, Google's Workspace servers refuse Claude's requests even after a user signs in.